A bookkeeping assistant mirrors each firm's billing tie into a true-or-false column called `is_linked`. Any response that the sync code can't match falls through to false, which sends the firm an email saying that it has been disconnected.

That fallback is wrong for Linked billing in Claude Platform OAuth, a Beta Service whose endpoints, parameters and behavior can change. The sync reads the firm's user profile with the status check, `GET /v1/user_profiles/{id}`, as the app's operator service account. Code that reads the result should treat a `connection_status` of `null` as unknown, and should do the same for a `type` that it doesn't recognize.

The column therefore needs a third state. When `connection_status` is `null` or its `type` is unfamiliar, the sync records "unknown". It doesn't mark the firm as linked or unlinked, and the disconnection email isn't sent.